"Will the labels get worse if the model can't see the whole menu of actions up front?" The question comes from a product owner at a music-streaming app, whose feedback sorter runs on Claude Sonnet 5 with a long list of integrations.

The change under discussion is tool search, where added tool definitions are marked `defer_loading` instead of being loaded in full. Anthropic's August 19, 2026 measurement on Claude Sonnet 5 found accuracy in the same range both ways. Every run, loaded or deferred, labeled 15 to 18 of 20 issues correctly, scored by exact match against gold labels (the reference answers). The added definitions were real ones from public MCP servers, with three runs per configuration.

All tool calls in those runs went to the agent's own two always-loaded tools. The result supports deferring tools that the sorter never calls and leaves deferred-tool use untested.